**Several tokens are listed on our Claude Enterprise MCP tunnel's page. How does the Owner tell which row is the exposed one, and what breaks when it's switched off?**

Match it by value. The tunnel's page, under **Organization settings > Tunnels** in claude.ai, shows a partial **Token** value for each entry. An Owner looks under **Setup tokens** or **Connect tokens**, depending on which kind leaked, finds the entry whose partial value matches, opens its three-dot menu, and selects **Revoke**.

For a connect token, expect an interruption. Each cluster or host that uses the revoked token disconnects and stays disconnected until it gets a new one. If three hosts shared that token, all three are affected, so tell the engineer who runs the tunnel stack to be ready to deploy replacements.